**How do I try out skill changes from a feature branch in Claude Managed Agents without merging them first?**

Name the branch in the `checkout` of the `github_repository` resource, which is the resource that mounts a GitHub repository on a session. Managed Agents (beta) loads repository skills from the repository state checked out at session start, meaning the branch or commit that `checkout` names. When `checkout` names none, the default branch is used, and your unmerged `.claude/skills` edits would be absent. Naming a commit instead ties the session's skills to that exact revision. The scan happens once, so after pushing more changes to the branch you need a new session. This works on cloud sandboxes only, and the loaded skills act as unreviewed agent instructions.